`instructions` is an optional field of `DiscoverResult`, the result that a server sends back for `server/discover` in Model Context Protocol (MCP) specification version 2026-07-28. It contains natural-language guidance for large language models (LLMs) on how to use the server effectively. Because it is optional, a discovery result may arrive without it. The specification's example value is a single sentence:

```json
"instructions": "This server provides weather and resource utilities."
```